**Inherited a Claude eval folder from a teammate who ran `/claude-api build-eval`. There are two JSONL files and a traces directory. Which is which?**

Each run of that eval layout leaves three kinds of output, by default under `.claude/hillclimb/<flow>/baseline/`:

- `results.jsonl` holds one JSON object per case, with the prompt, the grade and the per-case metrics.
- `traces/<id>_rep<k>.json` holds the full conversation for one case and one rep (a repeated run of the same case).
- `errors.jsonl` is a sidecar for attempts that broke before they produced anything scorable, such as an API error that outlasted the retries.

Read scores from the first, open the second to audit what Claude did on a case, and check the third for attempts that never reached a grade.